On Claude Pro or a standard Team seat, there is no included share of the plan's limits to use up before paying for Fable. Payment begins right away through pay-as-you-go usage credits, which cover usage that a plan does not include. The exception is the set of limited-time launch offers tied to Fable 5.2. Outside those offers, Claude Fable 5.2, Claude Fable 5.1, and Claude Fable 5 all sit outside these plans' usage limits.